If a bearing failed from misalignment at 1,400 hours, the preventive maintenance (PM) interval or procedure should probably change. According to the Claude for Manufacturing breakdown-diagnosis skill, that almost never happens today, because the person diagnosing is not the person who owns the PM schedule. The skill closes the loop by drafting the change for the maintenance planner after a diagnosis, specific to the asset and failure mode. When it lacks the current PM plan, its recommendation begins by asking for today's interval.